**Auto mode and wildcard shell allow rules**

Auto mode is a permission mode in Claude Desktop's Code in which a safety check decides on actions. In v6.6395.0 (2026-11-17), it was changed to ignore some wildcard shell allow rules in managed settings too. Examples are rules that name no program and rules that start with `$HOME`. The commands those rules would have matched go to the safety check, which then decides them.